**After adopting Workload Identity Federation for Claude, which controls on the identity provider side are still worth keeping switched on?**

Keep the ones your provider already supports: workload identity binding, conditional access and audit logging. Workload Identity Federation authenticates a workload to the Claude API by trusting a JWT that your upstream identity provider signs, so the authentication is only as strong as that provider. The Anthropic tokens it returns are short-lived, which limits the harm if one leaks, but federation is not a complete security solution on its own. Pairing it with those provider-side controls gives you defense in depth.